**Two of our organizations have Access Transparency. Do their events get mixed in one tree?**

They stay separate. Anthropic maintains one transparency log (beta) per organization: an append-only, cryptographically signed Merkle tree. Each log is named by its origin string:

```
axt.anthropic.com/<your organization UUID>
```

That origin is fixed for the life of the organization, so your two organizations have two logs with two permanent origins.

A log receives the Access Transparency events recorded for its own organization, namely `anthropic_access` and `cmek_preserve`. Every such event recorded after the log was created is appended to it. The log itself is created when the first Access Transparency event is recorded after enablement.